**Sending `"system": null` on a later turn**

Setting `system` or `tools` to `null` doesn't count as leaving them out. On a continue request, the kind that extends a conversation stored by the Claude Messages API in the message threads beta (header `message-threads-2026-08-12`), either field produces a 400 even with a `null` value. Omitting `previous_message_id` also produces a 400. These rejections matter for handler design because they carry no `error_code`, so logic that assumes the field exists on every thread error will miss them.